**Who you are, how you pay, what you may use**

The Claude API reports each of these as a distinct error. If the credential is bad, say an API key that has expired, been revoked or is malformed, expect 401 `authentication_error`. Trouble with payment information calls for a look at the payment details in the Claude Console at https://platform.claude.com (AWS Marketplace for Claude Platform on AWS), and it shows up as 402 `billing_error`. A key lacking permission for the requested resource means reviewing organization access and workspace settings in the Console, and that case is 403 `permission_error`.